# How to change a tenant-wide default in Claude for Government

This procedure is for a tenant administrator in Claude for Government who wants to change product behavior for the whole tenant, meaning all of the organizations that the tenant contains. The work is done on the Config page of the admin portal.

1. **Start in the tenant view.** The admin portal has a tenant view and an org view, and the tenant-level Config page belongs to the tenant view.
2. **Open Config.** Go to **Settings > Config**.
3. **Find the setting.** This page is where tenant-wide defaults for product behavior are set, so locate the setting whose default you plan to change.
4. **Preview the change.** The tenant-level Config page can show how a change would affect each organization. Use this to check the effect organization by organization, since the change is scoped to the entire tenant.
5. **Set the default.** When the preview matches what you intend, set the value as the tenant-wide default.

If the change turns out to be needed by only one organization, the tenant-wide default isn't the right tool. A tenant administrator can instead open that organization's own Config page and act on its behalf. To get there, select **Switch to org view**, choose the organization, and go to **Settings > Config**. The menu path is the same as in step 2, but in org view it leads to the chosen organization's page.